Two tools can return the same link to an agent on self-hosted Claude Managed Agents with different consequences. Coming from a custom tool, the link is fetchable, just like one from a user message, a search result or a fetched page. Coming only from an MCP tool, it isn't, until someone repeats it in a user message. This rule on where URLs originate governs the page-reading tool, `web_fetch`.